**`scripts/smoke_chat.py` for the entertainment vertical**

`scripts/smoke_chat.py` in anthropics/commerce-agents runs the sample conversations listed in the README of the entertainment demo, ACME Tickets. Called with `--vertical entertainment`, it runs the three storefront turns: asking for tier options, asking for a breakdown of the lower bowl price, and holding two tickets. Adding `--merchant` runs the merchant portal's sample turns.

```bash
scripts/smoke_chat.py --vertical entertainment
scripts/smoke_chat.py --vertical entertainment --merchant
```